**Comparison: three ways to review code in a long Claude Code session**

A developer who wants an implementation reviewed late in a Claude Code session can stay in the main conversation, run `/clear`, or use a subagent. A subagent is an isolated Claude instance that does a task in its own context window and passes back only the relevant results. Anthropic's guide to subagents describes what each choice involves.

| | Main conversation | After `/clear` | Subagent |
|---|---|---|---|
| Starting point | All accumulated context | Context and history reset | Fresh, with no conversation history or invoked skills |
| Perspective | Carries the conversation's assumptions and blind spots | Similarly unbiased slate | Clean slate, more objective feedback |
| Conversation history | Kept | Lost entirely | Kept intact |

Staying in the main conversation has a cost beyond bias. The guide observes that each file read and each tangent explored remains in the context window, which slows responses and raises token costs as a session lengthens.

The `/clear` command and a subagent both supply a fresh perspective, and they differ in what is given up. Clearing discards the history, whereas a subagent leaves the main conversation as it was. Subagents can also run several at a time, each with different permissions: read-only access for one doing research, for example, and full editing capabilities for one doing implementation.

To get the unbiased version, the guide advises asking for fresh context outright, as in "Use a subagent that does not see our previous discussion." It further recommends scoping the task clearly, requesting parallelization explicitly for independent tasks, and specifying whether summaries, specific findings or recommendations should be returned.